**Telling similar names apart later in the pipeline**

A name alone cannot show whether "Armstrong" is the first person to walk on the Moon or a jazz trumpeter, and merging the two would be wrong. Context has to be captured when the entity is first found. For that reason, the extraction prompt in the Claude Cookbook guide "Knowledge graph construction with Claude" has Claude write a single sentence describing every entity, based on the document at hand, so that similar names can be disambiguated afterward.